**Specifying the output shape to lower Claude API latency**

Specifying the output shape means telling Claude in the prompt what form its answer should take, ideally with an example of a finished answer. Given that target, the model stops narrating its way toward the result and writes fewer output tokens, which shortens the time to finish. The technique carries one risk: a shape may leave no room for content that the task requires. For that reason a new shape is validated on the eval, the test set that measures task quality, before it goes into use.